**Briefing: the owner's history as the reference point**

Four rules in the gotchas file of the proposal-builder skill (Anthropic's Small Business plugin) direct Claude toward the owner's established practice and records.

*Layout.* Claude is told to reproduce the owner's template exactly, weak parts included, and to hold suggestions until the proposal is out the door. An unfamiliar-looking proposal gets rebuilt by hand, undoing the skill's purpose. "Familiar beats better," the file says.

*Deposit.* Terms come from past proposals, and anything softer than the standard gets flagged:

```
Your usual deposit is 50%. I put 40% here since it's a repeat-adjacent
customer. Change it if you'd rather not.
```

The concern is cash flow, since an unnoticed slide from 50% to 25% on a material-heavy job can mean the owner finances the customer's equipment.

*Rates.* Where neither the history nor the rate card supplies a price, the line stays blank and Claude asks for a number. Filling a blank costs the owner five seconds, whereas a fabricated rate takes ten minutes to spot, might go unspotted, and can cost either the job or money on the job.

*Outcomes.* Each proposal should be logged as won, lost or no response, along with its final price and the reason when it is known:

```
Ridgeline — lost. USD 18,650. Dana said a competitor came in at USD 16,000.
Our per-unit was USD 3,550; theirs implies about USD 3,050.
```

Won proposals become comparables, the past jobs used to price later ones. The file rates lost proposals as even more valuable and notes that nothing else in the Small Business plugin captures them.